**This task is taking far longer than I expected and I need to quit the desktop app. Do I have to lose it and start over?**

You don't. Claude Code Desktop, the Code tab of the Claude desktop app, lets you move a session you already started to the cloud if a task takes longer than expected. Cloud sessions continue even if you close the app.

When you know in advance that the work will be long, send it to the cloud from the start. **Cloud** is one of the choices in the environment selector, the first control in the row under the prompt box. In the earlier layout, a new session shows the environment above the prompt box instead.